**I assume the QuickBooks AP aging detail call keeps bills and credits as separate lines, unlike the summary. Is that correct?**

That is correct, according to the QuickBooks report traps file in Anthropic's Small Business plugin. The file says `qbo_accounting_get_ap_aging_detail` lists every open bill and every credit as its own row with the right sign. Its sibling, `qbo_accounting_get_ap_aging_summary`, nets vendor credits such as credit memos, overpayments and returns into the aging buckets, which can turn a bucket negative. For accounts payable (AP) questions, the plugin's skills are told to read the detail report and total its rows themselves, keeping credits apart from bills.